**Q: I'm new to safety boards. In the sample text from the FDA/NIH template in Anthropic's clinical-trial-protocol skill, what rules does the board follow, and who hears its conclusions?**

In the example text for Section 10.1.6 of `FDA-Clinical-Protocol-Template.md`, the Data and Safety Monitoring Board (DSMB) operates under the rules of an approved charter. That charter is written and reviewed at the DSMB's organizational meeting, and each data element the board needs to assess is clearly defined at that time. The recipient of the DSMB's input is a placeholder for the protocol writer to fill in, with three choices offered: the study sponsor, National Institutes of Health staff, or another specified party.